# Decision guide: delete, archive or redact in the Anthropic Python SDK beta

Several beta resources in the Anthropic Python SDK offer more than one cleanup-style method. The methods differ in HTTP verb and return type: `delete` sends DELETE and returns a dedicated "deleted" type, while `archive` and `redact` send POST and return the resource's ordinary type. Pick by resource.

**A vault.** Both options exist as separate methods. `client.beta.vaults.delete(vault_id)` issues DELETE `/v1/vaults/{vault_id}` and returns `BetaManagedAgentsDeletedVault`. `client.beta.vaults.archive(vault_id)` issues POST `/v1/vaults/{vault_id}/archive` and returns `BetaManagedAgentsVault`.

**A credential inside a vault.** The same pair appears on `client.beta.vaults.credentials`. `delete(credential_id, *, vault_id)` sends DELETE to `/v1/vaults/{vault_id}/credentials/{credential_id}` and gives `BetaManagedAgentsDeletedCredential`. `archive(credential_id, *, vault_id)` posts to that path plus `/archive` and gives `BetaManagedAgentsCredential`. To read or edit the credential instead, call `retrieve(credential_id, *, vault_id)` (GET) or `update(credential_id, *, vault_id, **params)` (POST), both returning `BetaManagedAgentsCredential`. The vault ID is keyword-only in all four.

**A memory store.** `client.beta.memory_stores.delete(memory_store_id)` maps to DELETE `/v1/memory_stores/{memory_store_id}` and returns `BetaManagedAgentsDeletedMemoryStore`. Its counterpart `archive(memory_store_id)` maps to POST `/v1/memory_stores/{memory_store_id}/archive` and returns `BetaManagedAgentsMemoryStore`.

**One memory version.** The method here is `redact`, a POST to `/v1/memory_stores/{memory_store_id}/memory_versions/{memory_version_id}/redact` that returns `BetaManagedAgentsMemoryVersion`:

```python
version = client.beta.memory_stores.memory_versions.redact(
    memory_version_id, memory_store_id=memory_store_id
)
```

**A file.** Use `client.beta.files.delete(file_id)`, which sends DELETE `/v1/files/{file_id}` and returns `BetaDeletedFile`. Files arrive through `upload(**params)` (POST `/v1/files`, returning `BetaFileMetadata`), and `list(**params)` (GET `/v1/files`) returns them as `SyncPageCursor[BetaFileMetadata]`.